A game artist who works in Ghostty updates Claude Code and finds small pictures in her fullscreen transcript, while the conversation fades whenever she opens the model picker. She would like a plainer screen.

Both effects came with Claude Code 2.1.353. In fullscreen, it added image thumbnails in Ghostty and kitty, which enlarge on a click; tooltips that show a link's address on hover; and a hand pointer over buttons and links in Ghostty, kitty and foot. Dialogs such as `/model` now dim the transcript behind them. None of these four applies on third-party providers.

Two settings turn off the ones she dislikes:

```
CLAUDE_CODE_IMAGE_THUMBNAILS=0
CLAUDE_CODE_DIM_BEHIND_DIALOGS=0
```

The first removes the thumbnails, and the second stops the dimming.